# The life of an external key config, in sequence

An external key config is a resource in the Claude API's Organization endpoints that belongs to the caller's organization. The stages below show one order in which an administrator might use its endpoints.

**Before starting.** External key operations work within the caller's organization. `GET /v1/organizations/me` retrieves information about the organization associated with the authenticated API key.

**Creation.** The administrator creates a config, which the caller's organization then owns.

```
POST /v1/organizations/external_keys
```

**Validation.** The validate endpoint checks the config against the customer's KMS (key management service). `{external_key_id}` is the config's ID.

```
POST /v1/organizations/external_keys/{external_key_id}/validate
```

**Review.** One endpoint lists the external key configs in the organization, and another retrieves a single config by ID.

```
GET /v1/organizations/external_keys
GET /v1/organizations/external_keys/{external_key_id}
```

**Change.** Updates are partial. The request carries the fields to change, and fields that it omits keep their existing values.

```
POST /v1/organizations/external_keys/{external_key_id}
```

**Removal.** The DELETE method on the config's path deletes it.

```
DELETE /v1/organizations/external_keys/{external_key_id}
```

Three of the six external key operations use POST and differ by path: the collection path creates, the path ending in the ID updates, and the path ending in `/validate` validates. The path ending in the ID also serves retrieval with GET and deletion with DELETE.